**Six of us are going away together and the group chat is chaos. Does Tineo give everyone a say, or is it one organizer's tool?**

Tineo, the travel-planning service that connects to Claude as a marketplace plugin, supports planning as a group. It offers shared itineraries, polls and checklists, and Tineo describes their purpose as letting everyone help shape the trip and keep up with changes. For a party of six, the shared itinerary keeps the plans in one place, a poll can put a choice to the group, and a checklist can track what remains to be done. With Tineo connected, Claude can also invite travel companions and assign travelers to individual plans.